**A laptop trial today, team login next week**

Before asking IT for anything, a developer at a bike-share company wants to see the browser interface of self-hosted Claude Managed Agents for himself. If he likes it, the operations team will need to log in too.

For the trial on one machine, the release includes a mock sign-in provider, and he can try the console (the webpage that the server serves at its API address) with that.

Team use needs an administrator to set up sign-in, once, in three steps:

1. Set up single sign-on, including the terminal login that lets developers log in from a terminal.
2. Serve the console over HTTPS, with a proxy that terminates TLS in front of port 8400.
3. Add the console's address to the identity provider application registered for the terminal login.

Opening the console and signing in checks the setup.